Managed Agents: Chat SDK is a Claude Quickstarts project (GitHub repository anthropics/claude-quickstarts) that provides a browser chat app powered by Claude Managed Agents and Vercel's Chat SDK. It pairs a persistent Managed Agents session per conversation with a chat surface. In the app, a research analyst researches with web search and streams its brief token by token while a live feed shows the tool calls. Swapping the Chat SDK adapter lets the same handler run on Slack, Teams, Discord, Telegram, or WhatsApp.